A log-analysis agent keeps reaching odd conclusions, and its developer wants to see what its tools received and returned. She also wants to reread earlier output while the agent continues working.

The terminal view of `ant beta:sessions connect`, the `ant` CLI command that attaches to a Managed Agents session, handles both needs. Ctrl+O toggles detail, which shows tool inputs and results, token usage and status events. To begin with detail expanded, she adds `--verbose` or `-v`:

```sh
ant beta:sessions connect sesn_011CZkZAtmR3yMPDzynEDxu7 --verbose
```

PgUp and PgDn scroll the transcript. Scrolling up pauses live following, which lets her read an earlier tool result while new activity arrives. Pressing End resumes following. If the view appears to have stopped updating after she scrolled up, End is therefore the key to press.